The Claude Messages API offers two delivery methods for search results, the `search_result` blocks that hold a developer's citable content. In the first, a custom tool returns the blocks in its tool result; tools fetch content at runtime, which supports dynamic RAG (Retrieval-Augmented Generation). In the second, the blocks appear as top-level content directly in a user message, which suits content that was pre-fetched or cached. The choice depends on whether the content is already in hand when the request is built.